A roofing contractor opens Claude on a Wednesday night, anxious about wages, and has no idea which tool to ask for. He types, "will I have enough to pay the crew." With Anthropic's Small Business plugin installed, that sentence is enough, because it is one of the phrases listed for the plan-payroll skill.

The skill is meant for small business owners whenever payroll is the worry. Its other example triggers are "can I make payroll," "payroll is due Friday," "plan payroll," and "I need to run payroll but money is tight." The plugin includes a router that understands plain English, so the owner does not have to memorize skill names. Once invoked, plan-payroll forecasts cash, drafts overdue-invoice reminders if there is a gap, and prepares the run for him to submit.